Several departments at Darnell's company have set up Claude on their own. As head of security, he wants a list of where it is deployed, control over what it is permitted to do, and a way to check that his rules hold up.

Cyera Agent Guardian is built for these tasks. Anthropic announced it on November 4, 2026 as a new listing on Claude Marketplace, where teams find partner tools and services for Claude. By Anthropic's description, it does three things: it inventories Claude deployments, it governs permissions before Claude runs, and it enforces policy on prompts, files and tool calls.

For Darnell's last wish, Cyera Agent Guardian helps teams test those controls through red teaming, the practice of attacking one's own defenses on purpose. He can request to buy it from Cyera's listing on the marketplace.